An IT administrator at a school district is setting up a nightly script that talks to Zoom through a Server-to-Server OAuth app. The setup notes she was given mention a value that identifies the account, and she wonders which variable holds it and which page shows it.

The Zoom plugin in the anthropics/knowledge-work-plugins repository answers this in its environment variables hub, a table of common `.env` keys across Zoom products. The key is:

```
ZOOM_ACCOUNT_ID=
```

The hub associates `ZOOM_ACCOUNT_ID` with Server-to-Server OAuth flows, and names no other product for it. To fill it in, the administrator signs in to Zoom Marketplace and opens the credentials of her Server-to-Server OAuth app, where the hub says the value is found. Further OAuth specifics are kept in the plugin's `oauth` skill, in its own `references/environment-variables.md` file.